`ANTHROPIC_AWS_WORKSPACE_ID` is the environment variable that supplies a workspace ID to `AnthropicAWS`, the Anthropic Python SDK's client for Claude Platform on AWS. Setting it is the alternative to passing `workspace_id` to the constructor. The `AnthropicAWS` client is in beta, and its extra dependencies come from the `aws` pip extra.

```bash
pip install "anthropic[aws]"
export ANTHROPIC_AWS_WORKSPACE_ID="your-workspace-id"
```

```python
from anthropic import AnthropicAWS
```